Out of habit, Yusuf keeps every GitHub repository he owns private. He coaches a youth swim club and built a practice-plan helper with **Create with Claude** in claude.ai. He has already exported it as a folder from the conversation where Claude made it, filled in his name, and checked `plugin.json` and `README.md`. His cursor is hovering over the private option as he creates a home for the files.

For a listing in Anthropic's directory, the repository must be public. His helper is a plugin, a package of skills, commands, and connectors, and the directory reads plugins from a GitHub repository. The final step therefore has two parts: Yusuf pushes the plugin folder to a public GitHub repository, and then he follows the standard process for submitting a plugin, which is the normal route into the directory.